# Skills and command names in Claude Code 2.1.332

Skills and commands in Claude Code are found by name in the `/` menu. The release of November 25, 2026, version 2.1.332, changed where skills can come from, how their loading can be controlled and which names are available.

## A new origin: MCP servers

The release added skills from MCP servers, as a beta feature. Such a skill appears in the `/` menu in the form `server:skill`, so the entry shows the server along with the skill. All other skills kept the names they already had.

## Control at load time

A skill or command can contain inline shell commands. Version 2.1.332 added a hook event, `PreSkillShellCommand`, that can refuse those inline commands as the skill or command loads. There is a compatibility cost: on Claude Code 2.1.331 and older, a settings file that names this event opens a dialog at start. A settings file shared with people on those versions will show them that dialog.

## A reserved name

On Macs with computer use turned on, `computer-use` became a reserved skill name. A skill or command of your own with that name stops loading, and a notice at start-up tells you to rename it. Computer use on macOS also moved to newer safety rules in this release, with the result that some actions are refused and typing can be slower.

## A renamed concept

The wording for scheduled work changed as well. `/schedule`, permission prompts and the cloud offer in `/loop` began saying "cloud scheduled task" where they had said "routine" or "cloud schedule". The `/routines` command still works.